**Reading large Claude batch output one result at a time**

Processing a large result set from the Message Batches API does not require loading all of it into memory. A Python program can receive the results as a stream, branch on each result type (such as `"succeeded"`, `"errored"` or `"expired"`), and use `result.custom_id` to tell which request it belongs to. The streaming call in the Python SDK is `client.messages.batches.results`.

```python
import anthropic

client = anthropic.Anthropic()
batch_id = "msgbatch_01HkcTjaV5uDC8jWR4ZsDV8d"

for result in client.messages.batches.results(batch_id):
    outcome = result.result
    match outcome.type:
        case "succeeded":
            print(result.custom_id, "succeeded")
        case "errored":
            print(result.custom_id, "failed")
        case "expired":
            print(result.custom_id, "expired")
```